Yusuf builds quiz content about wildlife from a prompt with two placeholders, `{{animal}}` and `{{topic}}`. When he asks Claude for sample values, he wants each one returned in its own labeled spot so he can tell them apart.

The Claude Cookbook notebook "Generate synthetic test data for your prompt template" (August 16, 2024) handles this with the Python function `construct_variables_block(prompt_template)`. It builds the variables block for the data-generation prompt, with one XML tag for each variable (a double-curly-brace placeholder) and a bracketed instruction inside:

```
<animal>
[a full, complete, value for the variable "animal". (You do not need to repeat the variable name inside the tags.)]
</animal>
<topic>
[a full, complete, value for the variable "topic". (You do not need to repeat the variable name inside the tags.)]
</topic>
```

This block goes into the generation prompt as the requested output format.